**Beginner question. If Claude Fable 5.1 answers the first turns and Claude Fable 5 continues, the thinking carries over since they're one family, doesn't it?**

No, Claude Fable 5 drops those blocks. Starting with Claude Fable 5.1, the thinking blocks in a response (the parts that hold the model's reasoning) are bound to the model that produced them, and sharing the Fable name does not grant access. Apart from Claude Fable 5.1 itself, exactly three models can read its thinking blocks: Claude Mythos 5.1, Claude Fable 5.2 and Claude Mythos 5.2. Every other model drops them. The two Mythos models are limited to verified organizations, so for most developers the handoff that keeps the thinking is to `claude-fable-5-2`.